**Three fiscal years in nine rows**

An analyst who wants a company's recent financial trajectory in one place gets three fiscal years side by side, in millions of dollars, each column headed by the actual fiscal year. Reading down, the rows run Revenue, Revenue Growth %, Gross Margin %, EBITDA, EBITDA Margin %, Net Income, EPS (Diluted), Free Cash Flow and Net Debt. This layout is the Financial Summary of the equity research tear sheet, as specified by the tear-sheet skill in S&P Global's partner-built plugin, published in anthropics/financial-services.